Hank runs a small fencing crew and has never linked any of his software to Claude. He assumes that a regular weekly report is only for businesses with everything hooked up.

The report-pack skill in Anthropic's Small Business plugin, which delivers an owner's recurring report on a schedule, covers his case. For an owner with no connectors at all, meaning no tools linked as data sources, it says "the CSV path is the pack."

The instructions give Claude three things to do: ask once for the export, run the identical report from the file, and keep the cadence. Hank therefore supplies a CSV export when asked, and the report run from that file is the same one a connected source would feed. His delivery schedule stays in place.